**Activity Feed exports as long-term verification material**

An Activity Feed export of Access Transparency events stays useful in two ways. Passed to `axt-verify events FILE`, it lets you prove at any later date that your copies remain committed in the transparency log (beta) under its current checkpoint. That command never re-reads the feed, so it says nothing about what the feed serves today. The export fills that gap as the baseline: re-export the same range later and compare the new result with what you kept.